Zero data retention (ZDR) does not extend to Claude Managed Agents (beta), and that includes event deltas, the live previews of response text. One exception exists: self-hosted Managed Agents under Legacy ZDR. Sessions are stateful resources, and their transcripts persist until you delete them. The endpoints subject to this data handling are:

```
/v1/agents
/v1/sessions
/v1/environments
```